**An unexpected batch entry with `models: null`**

*After I turned on `include_inherited=true`, my Claude workspace limits script choked on a `batch` entry that we never configured. Is that a bug?*

It's expected. With that flag, the Rate Limits API's workspace list (an Admin API endpoint) returns every group that applies to the workspace and has an organization-level value, whether or not the workspace overrides anything in it. A `batch` group can appear with `models` set to `null` and an inherited `enqueued_batch_requests` limit, so guard for that in Python:

```python
models = ", ".join(entry.models) if entry.models else ""
```

Here `entry` is one item of the listing. Model groups follow their own rule: one applies when the workspace can access at least one of its models.